The host `bridge.claudeusercontent.com` needs attention when a Claude Enterprise organization with a proxy builds its IP allowlist (beta), the set of IP ranges from which its covered apps can be used. Four features connect through it: Claude in Chrome, Cowork, Remote Tools, and work across apps in the Office add-ins. If the proxy's outbound address for this host differs from the one for `claude.ai` and `api.anthropic.com`, that address has to be listed as well.